**Q: I've had 1568 hard-coded as Claude's image size limit for ages. Is it still valid on Claude Sonnet 5.6?**

It's outdated for this model. The limits for each image have risen:

| Limit | Claude Sonnet 4.6, Sonnet 4.5, Sonnet 4, Haiku 4.5 | Claude Sonnet 5.6 |
| --- | --- | --- |
| Long edge | 1,568 pixels | 2,576 pixels |
| Visual tokens | 1,568 | 4,784 |

Two things follow. Large images cost more: a 2,000×1,500 image uses about 2.5 times as many tokens on Claude Sonnet 5.6. And if your constant feeds code that rescales point or bounding-box coordinates, switch to the higher limits. The lower ones can give wrong coordinates with no error.